**Binding rules through `issuer_id` when clusters share an issuer URL**

`issuer_id` ties a Workload Identity Federation (WIF) rule to one federation issuer, identified by an `fdis_...` ID. That binding matters when several Kubernetes clusters report the same issuer URL. An inline-JWKS issuer, whose signing keys are pasted in at registration, should be scoped to a single cluster. Register each cluster's JWKS as a separate federation issuer, then bind that cluster's Claude API rules to that issuer only.